Deciding whether members of a Claude for Government organization can sign in to Claude Code, Claude Desktop, Claude for Microsoft 365, or other Claude products happens during setup in the step called **Products**. Completing it is optional. A tenant administrator sees it in the tenant setup wizard if there is a single active organization; in a tenant with several, it belongs to each organization owner's organization setup wizard.